**Q: Claude Sonnet 5.5 stops early on coding tasks at `medium` effort. Can't raise effort. Prompt fix?**

Add this to your system prompt:

```text
Keep working until everything the user asked for is done, and only stop to ask when you can't go on without the user or before a risky step.

When the work the user asked for is done and checked, stop and report. Don't add features, tests, files, docs, or refactors that weren't asked for. If you think one would help, mention it at the end instead of doing it.
```

Claude Sonnet 5.5 then carries more of the work through at `low` and `medium` effort, so expect longer and costlier sessions at those levels. Keep your own rules about risky or irreversible actions in the system prompt, since this text doesn't replace them.